The `report-pack` skill in Anthropic's Small Business plugin has a spec-confirmation gate that applies only to new reports. Its first step calls `report-builder`, which checks saved definitions first. A brand-new pack gets one confirmation from the owner before it runs, while a pack that already has a saved definition reruns without re-interviewing the owner. The skill's reason: "Re-asking someone to describe a report they defined last month is the fastest way to make this command feel broken."